**Q: Quickest path for my eval script: copy the system prompt out of the app and call the Claude API directly? Importing the app itself is a bit of a pain.**

Take on the import work. The runner, which is the part of the eval that executes each input, must call your application's actual entry point: the function or command that production uses. A Claude API call rebuilt from scratch inside the eval script is a second implementation, and it diverges from what production does silently, with no error to alert you. The scores then describe your copy and measure the wrong thing. If your app exposes a function that takes a request and returns the answer, have the runner pass each input to that function.